Because the interface, the trait and the attribute for Claude's structured outputs (responses shaped by a JSON schema) are used together in a PHP model, it is easy to assume that they share a namespace. The Claude PHP SDK keeps each in a different one:

```php
use Anthropic\Lib\Contracts\StructuredOutputModel;
use Anthropic\Lib\Concerns\StructuredOutputModelTrait;
use Anthropic\Lib\Attributes\Constrained;

class Venue implements StructuredOutputModel
{
    use StructuredOutputModelTrait;

    #[Constrained(description: 'Name of the venue')]
    public string $name;
}
```

What the class implements comes from `Anthropic\Lib\Contracts`, the trait it uses comes from `Anthropic\Lib\Concerns`, and the attribute on its properties comes from `Anthropic\Lib\Attributes`.